CoDesign, listed as "Codesign", is a plugin in the Claude marketplace on claude.com. Its listing says that it gives AI agents a real design engine, and it names Claude Code, Codex and PI as examples of such agents. The results are described as genuine, editable designs. The listing sets these against flat images, which is the kind of output the plugin is meant to avoid.